**Am I right that Claude won't save a new subscriber segment in Campaign Monitor until I've said yes?**

Yes. With the Campaign Monitor plugin for Claude, a segment (a subset of your subscribers, such as those who have gone quiet) is previewed first, with an estimated size, and saved once you approve it. You might start with "Build a segment of subscribers who haven't engaged in 90 days." To help you understand your audience, the plugin also shows your subscriber lists, the custom fields on those lists and the segmentation options available, so you can see what a segment could be built from before committing to one.